# How to choose workspace folders for Claude Desktop SSH hosts

The Claude Desktop setting `allowedWorkspaceFolders` decides where an SSH remote session, in which Claude Code runs on a remote host, may start. Claude Desktop refuses to start a session in a directory that falls outside every entry.

1. **Collect the folders where users work on the host.** Those are the entries to list.

2. **Write paths the way the host reads them.** There, `~` stands for the SSH user's home, and entries written with `%VAR%` are ignored.

3. **Leave out homes.** Don't list the SSH user's home, or a folder above it such as `/home`. A home holds SSH keys and shell startup files, and Claude can read them once their folder is listed. Marking `~` with `mode` set to `ro` is no remedy, because Claude can still change those files.

4. **Follow every symbolic link before you list it or its target.** Claude Desktop drops some listed links, for example a link inside another listed folder. It then refuses to start a session in a folder that only such a link allows. What to list depends on the destination:

| The link leads to | What to list |
| - | - |
| An SSH user's home, or a folder containing one | Neither link nor target. List working folders inside homes, such as `~/projects`, with each path written from `~` and not from the link. |
| A hidden folder in a home, such as `~/.ssh`, or a folder inside one | Neither link nor target. Have users work in a folder that isn't hidden and isn't their home, and list that one. |
| Any other folder that users should work in | The real folder, in place of the link. |